**How can users see what Claude Opus 5.6 is working on during long thinking?**

*Our chat app used to fill the wait with the thinking summary, which people liked. On Claude Opus 5.6 the summary comes late and they stare at a blank panel. Is there anything descriptive I can show in the meantime?*

Ask the Claude API for thinking titles in place of summaries by setting `display` to `"titles"`. On Claude Opus 5.6 and Claude Sonnet 5.6, a summary appears only after the reasoning in its `thinking` block ends, so it can't describe work in progress. Titles are the option for showing what Claude is working on while it thinks. In a stream with `display: "titles"`, every `thinking_delta` event that has text carries one thinking title, which your panel can show as it arrives.